An IT lead at an engineering consultancy runs the AI assistant for Office through the company's own gateway. He is documenting the firewall rules and has been searching the add-in's options for a toggle that ends its background reporting.

Claude for M365 has no such toggle for his setup. His is a third-party platform deployment, meaning that the add-in connects to the organization's own provider. In these deployments, including those managed from the Enterprise Admin Console, no add-in setting stops usage events or error reports.

The control that he does have is on the network. He can block the Sentry host listed in the Claude for M365 network allowlist. His documentation should record the limit of that rule: blocking the Sentry host does not stop the crash reports that the add-in sends to Anthropic.